# Which Google Cloud Request Do I Need for Claude Token Counting?

Google Cloud offers two routes to the Claude Token Count API, the endpoint that counts a Message's input tokens without creating the Message. One is Anthropic managed and the other is Google managed. Identify which route you use, then match the request to its column.

| | Anthropic managed | Google managed |
|---|---|---|
| Host | `claude.googleapis.com` | `aiplatform.googleapis.com` |
| IDs in the path | project and workspace | project |
| Path ending | `/invoke/v1/messages/count_tokens` | `/models/count-tokens:rawPredict` |
| API version | header `anthropic-version: 2026-10-21` | body field `"anthropic_version": "2026-10-21"` |

**On the Anthropic managed route**, POST to the address below, supplying both the Google Cloud project and the workspace ID:

```
https://claude.googleapis.com/v1/projects/$ANTHROPIC_GOOGLE_CLOUD_PROJECT/locations/global/workspaces/$ANTHROPIC_GOOGLE_CLOUD_WORKSPACE_ID/invoke/v1/messages/count_tokens
```

Three headers accompany it: `Content-Type: application/json`, `anthropic-version: 2026-10-21` and `Authorization: Bearer $(gcloud auth application-default print-access-token)`.

**On the Google managed route**, the example omits the version header and states the version inside the JSON, where the key has an underscore in place of the hyphen. The position in the URL where a model name might be expected is filled by `count-tokens:rawPredict`, and the model being counted for appears in the body as `"model": "claude-opus-5-5"`.

Two things hold whichever route applies. Authentication is the same bearer token from `gcloud auth application-default print-access-token`, and both example URLs contain `locations/global`. The credential therefore cannot tell you which route a script targets, so look at the host and at where the version is written.